Check whether one of your Claude Console organizations has already been granted access before asking for it. If so, signing in to the Claude Console and switching to that organization is the step to take. If not, the Anthropic account team is the contact for a request. These are the two routes into self-hosted Claude Managed Agents, which isn't available until access has been granted.